A "polish my instructions" link in a greeting-card design app forwards the user's text to a Claude API endpoint, and a neighboring link turns a finished prompt into a reusable template. The developer is checking why such calls would start returning errors in late August 2026.

Both links use the experimental prompt tools APIs. On July 17, 2026, these were announced as retiring along with the legacy Workbench in the Claude Console on August 17, 2026. Three endpoints were affected:

```
/v1/experimental/generate_prompt
/v1/experimental/improve_prompt
/v1/experimental/templatize_prompt
```

They generated, improved, and templatized prompts respectively. After removal, requests to them return an error, and retrying does not help with an endpoint that has been retired. The developer searches the codebase for these three paths and removes or reworks each feature that calls them.